CLA.md is a file in the GitHub repository anthropics/claude-for-legal. It holds the Individual Contributor License Agreement v2.2 for the Claude for Legal project, a collection of reference agents, skills, and data connectors for legal workflows. The agreement identifies Anthropic, PBC as the party that owns and manages the project, and it refers to Anthropic, PBC throughout its text as the "Company."